A tool call in a streamed Claude Messages API response may never be closed. Its `tool_use` block can remain open with no `content_block_stop` event, and in that case no further content block comes after it. An application deciding whether to execute the tool should therefore look at why the message ended, and run tool calls only if the stop reason is `tool_use`.